For Claude to receive each user's address during Google Workspace single sign-on, Google has to send it in an app attribute called "email". In the standard setup, the value comes from the Google Directory attribute "Primary email". An admin pairs the two in the Google Admin console while building the custom SAML app for Claude, in the step called Attribute mapping, and then clicks "Finish."